**Do Claude's interactive charts open in a side panel and stay there?**

Neither part is true. The interactive charts, diagrams and visualizations that Anthropic introduced in beta for Claude's chat conversations on March 12, 2026 appear in-line, within the conversation itself, rather than in a side panel. They are also temporary: Anthropic says that "they change or disappear as the conversation evolves." A visual from earlier in a chat may therefore look different, or be gone, later on. Permanence belongs to artifacts, the tools and documents that Claude creates to be shared or downloaded as more polished work.